# Checklist: inspecting each response in a Go agent loop on a message thread

A Go agent that uses the SDK thread helper for Claude API message threads (beta) gets an ordinary message back from every turn, while the server holds the conversation. Two places in that message, `stop_reason` and `usage.iterations`, determine what the next turn looks like.

**1. Is `stop_reason` `"refusal"`?** The response reaches the code as usual, but the helper has not kept the turn and has taken back the messages of that call. The following turn starts a fresh thread from the conversation before the refused turn. Abandoning a stream after it shows `stop_reason: "refusal"` has the same result.

**2. Is it `"pause_turn"`?** Call `Send()` with no messages to resume. C# uses the same name, Python uses `send()` and Ruby uses `send_message()`.

**3. Is it `"compaction"`?** This comes from compaction at a token threshold, which threads accept on the Claude API, Claude Platform on AWS and Claude in Microsoft Foundry. If the loop simply proceeds, the next turn meets a 404 error, and the helper either resends the full conversation with the block in a new create request or stops using `thread`. The API might not store that replay because messages come before the block, which leaves the helper replaying every turn or unthreaded. To send only the summary, verify that the block's `content` is not `null`, then start a new thread from `thread.Params` whose `messages` is a single `assistant` message with just that block. When `stop_reason` is `"refusal"` instead, include the taken-back messages in the next request.

**4. Does `usage.iterations` hold a `fallback_message` entry?** A server-side fallback model (Claude API) wrote the response. The helper keeps it and makes the next turn a full create request with the same `model` and `fallbacks`, with no 404 error first.